**Q: Which events tell me a Claude Managed Agents session stopped, and why it stopped?**

Watch for `session.status_idle`, which carries a `stop_reason` such as `end_turn`, `requires_action` or `budget_reached`. Errors arrive as `session.error`, with a typed `error` plus a `retry_status`.

The other status events are `session.status_running`, `session.status_rescheduled` and `session.status_terminated`. You will also see `session.deleted`, `session.updated` and `session.usage`, a cumulative usage and list cost snapshot emitted right before every idle. Multiagent sessions add `session.thread_*` events.